The canva-creator skill, from Anthropic's small-business plugin, tells Claude not to use Canva for the email rows of a campaign calendar under any circumstance. The ban covers templates, autofill, design copies, asset uploads and exports. The skill gives two reasons: email-template autofill produces placeholder graphics when image slots exceed available photos, and variation thumbnails fail to render in chat previews. If the owner asks for a Canva email design, the skill points to `reference/gotchas.md` for the redirect language.